**Q: We're on the Team plan. I started a task with the "Cowork" option and expected computer use to be there. Shouldn't Claude Cowork have it automatically?**

It doesn't. On Claude Team and Enterprise plans, computer use is in beta and stays off until your organization turns it on. Even after it is enabled, on those plans it works in two places: chats in the unified Claude experience (which, on Enterprise plans, brings Chat and Cowork together) and Claude Code. It does not work in tasks started with the "Cowork" option. Some compliance settings also rule out computer use, so an organization with one of those settings can't use it.